**Implementation timeline follow-up**

An implementation timeline is a sheet that Claude can add to a program toolkit, the Excel planning workbook it built earlier in the conversation. The follow-up prompt asks for Gantt-style visual formatting and a first year broken into phases: planning/partnership development, staff hiring and training, participant recruitment, program launch, and ongoing operations. It also asks for key milestones, dependencies and decision points.